**My PyMuPDF lookups land a page off when I use the page numbers from Claude's PDF citations. What's the right conversion?**

Two offsets are involved. A `page_location` citation, the Claude API's format for PDFs, counts pages from 1, while PyMuPDF indexes them from 0. In addition, `end_page_number` points one past the last cited page. The Claude Cookbook's Citations notebook therefore subtracts 1 from the start and 2 from the end in Python:

```python
doc = fitz.open(pdf_path)

start_page = citation.start_page_number - 1  # Convert to 0-based index
end_page = citation.end_page_number - 2
for page_num in range(start_page, end_page + 1):
    page = doc[page_num]
```

For a citation with start 1 and end 2, both variables become 0, and the loop visits only `doc[0]`, the first page.